**Where do I tell my Claude Managed Agent which websites it's allowed to visit?**

Put a domain list on the web tools themselves. In Claude Managed Agents, which uses the beta header `managed-agents-2026-04-01`, an agent's built-in tools come from the agent toolset, a `tools` item of type `agent_toolset_20260401`. That item has a `configs` array of per-tool entries. The entries named `web_search` and `web_fetch` are where the site restrictions go. This Python value shows the shape:

```python
toolset = {
    "type": "agent_toolset_20260401",
    "configs": [
        {"name": "web_search", "allowed_domains": ["arxiv.org"]},
        {"name": "web_fetch", "blocked_domains": ["ads.example.com"]},
    ],
}
```

Pass it in the `tools` list when you call `client.beta.agents.create`. C# and Go spell the array `Configs`.